# Worked example: covering an intake channel with Claude Tag

A team runs a Slack channel where colleagues post requests, and many repeat earlier reports. The channel's owner wants Claude Tag to handle first response.

She starts with automatic triage:

```text
@Claude remember for this channel: when someone tags you on a request, check whether it duplicates something already reported, answer it directly if the answer exists, and otherwise route it to the right owner with a one-line summary.
```

No time appears in the message, because triage is a standing role and not a schedule. The opening words "remember for this channel" save the instruction to channel memory, and as a result it applies to everyone's threads.

The role has a gap. It acts when someone tags Claude on a request, and some colleagues post without tagging. A weekly rollup routine, a job that Claude runs on a schedule, is the companion that sweeps those posts. The standard weekly digest gives any channel one end-of-week recap:

```text
@Claude every Friday at 3pm Eastern, post a digest of this week in this channel: what got decided, what's still open, and anything waiting on someone.
```

For an intake channel, the rollup should also cover posts that never tagged Claude, so she adapts the message to ask for those as well.

On Friday the rollup lists a request that nobody picked up. The owner wants Claude to take it further, so she writes a reply under the rollup and mentions `@Claude` in it. A reply with that mention is how anyone follows up on a routine's post.